Revocation of a customer-managed key (CMEK) on Claude Platform removes Anthropic's ability to decrypt what the key protects, and it doesn't work as data deletion. The CMEK is the key your organization holds in its own key management service. After you revoke or disable it, the data still exists, reads that already took place aren't reversed, and a small set of records remains outside the key's coverage. Deleting the key is a separate action, and it can't be undone.